**The "Navigation refused" error result**

`Error: Navigation refused. Only http and https URLs are allowed.` is suitable text for an executor that blocks a URL scheme in the Claude API's browser use tool (`browser_toolset_20260801`). The executor is your application's code that carries out Claude's browser calls. It sends the refusal as an error result, whose `content` can be a plain string:

```json
{
  "type": "tool_result",
  "tool_use_id": "toolu_01LeUTyqkhRxBFq1QTG3pkwN",
  "toolset_name": "browser",
  "is_error": true,
  "content": "Error: Navigation refused. Only http and https URLs are allowed."
}
```